Windsor.ai for Paid Media, a plugin in the Claude marketplace, produces reports on advertising results. It shows spend, clicks and conversions broken down by platform, campaign, ad set and ad. It also gives CPA (cost per acquisition) and ROAS (return on ad spend), with the condition stated in its listing that these appear where reported.